An online plant shop already handles logins through an authentication library. To add a Claude login, its developer wants to override the step where the library redeems the login code, pasting in a hand-written HTTP call that sends the code, the code verifier and a client assertion (a short-lived JWT from the shop's identity provider).

Sign in with Claude, currently in beta, has a pitfall here. If the library's token request is replaced with a custom request to `https://auth.claude.com/v1/oauth/token`, the library might skip security checks. Anthropic's guidance titled "If you use an authentication library" is the thing to read before making the swap. However the request is sent, the flow's requirements remain: check `state`, `iss` and `error` on the callback, verify the ID token's signature, and confirm its `iss`, `aud`, `exp` and `nonce` claims.